An error that would alter a user's code, conclusions or decisions deserves a plain, brief mention before the work continues. A slip with no effect on the user can be repaired silently; in prompt wording, "make the fix and move on without noting it." Spelling out this distinction is useful in user-facing products built on Claude Opus 5, which comments on its earlier misstatements more often than prior models do. The behavior being limited is called correction narration.